**List Files on Microsoft Foundry**

On Microsoft Foundry, the Claude API's List Files endpoint is served from the Foundry resource's own host, `$ANTHROPIC_FOUNDRY_RESOURCE.services.ai.azure.com`, under the path `/anthropic/v1/files`. The request authenticates with the `api-key` header, which holds the Foundry API key, and sends `anthropic-version` with the value `2026-10-21`. The response contains file metadata.

```bash
curl https://$ANTHROPIC_FOUNDRY_RESOURCE.services.ai.azure.com/anthropic/v1/files \
    -H 'anthropic-version: 2026-10-21' \
    -H "api-key: $ANTHROPIC_FOUNDRY_API_KEY"
```